Every text block that Claude returns from a `Create<T>()` call is parsed back into `T` by the Claude C# SDK, where `T` is the class or record that defined the JSON schema for structured outputs. A single chained expression collects those values and keeps the first one of the right type, if there is any:

```csharp
// response came from client.Messages.Create<Invoice>(...)
if (response.Content.Select(block => block.Parsed()).OfType<Invoice>().FirstOrDefault() is { } invoice)
{
    Console.WriteLine(invoice);
}
```

`Invoice` stands for your own record. The per-block accessor that supplies each value is `Parsed()`.